**I stored a session ID from a previous run. Right now I loop over `list_sessions()` until it matches. Does the Python Agent SDK have a direct lookup?**

It does: `get_session_info()` reads one session's metadata by UUID without scanning the full project directory. The call is synchronous and returns immediately.

```python
def get_session_info(
    session_id: str,
    directory: str | None = None,
) -> SDKSessionInfo | None
```

You get an `SDKSessionInfo`, the same metadata type that `list_sessions()` returns, or `None` when the session isn't found, so test the result before using it. Omitting `directory` makes it search all project directories.

```python
from claude_agent_sdk import get_session_info

info = get_session_info("550e8400-e29b-41d4-a716-446655440000")
if info:
    print(f"{info.summary} (branch: {info.git_branch}, tag: {info.tag})")
```